Attributing a Claude API request to a profile takes two pieces of SDK code: one that creates the profile and one that performs the attribution. Later, the same profile can be updated or deleted. The Claude Platform feature behind this is User Profiles. Its rules are set out per cloud platform, so a developer should read those for the platform in use, and its eligibility check addresses which customers qualify for zero data retention.